**The first content block may be prose, not the tool call**

Code that inspects only the first item of `content` can miss Claude's file request. In a Claude Messages API response that uses the text editor tool (`str_replace_based_edit_tool`), a brief `text` block may lead, and the request follows it in a block with `id`, `name` and `input` fields, for example `"input": {"command": "view", "path": "primes.py"}`. That second block has the type `tool_use`, and the response as a whole signals the call with `stop_reason` equal to `"tool_use"`.